A biostatistician on a device trial has chosen a model for a secondary outcome but has not settled which patient characteristics to adjust for. She wonders how much the protocol must commit to now. Section 9.4.3 of the FDA clinical protocol template, in the clinical-trial-protocol skill of Anthropic's anthropics/healthcare repository, sets out what to write.

For each secondary endpoint it asks for the statistical procedure, with multiple regression, repeated measures mixed models, logistic regression and Analysis of Covariance (ANCOVA) as examples. It also asks for the covariates and factors in the model, the rationale for the covariates, and how they will be selected to achieve a parsimonious model. Deferral is possible: if the decision to specify covariates is left for the SAP (statistical analysis plan), the protocol is to say so in Section 9.4.3. She names her procedure and records the deferral there.